A senior partner reviewing a junior colleague's estate brief sees that most account details came through, while one field shows an error. He wonders whether that blank means the platform has no value for it.

It doesn't. In Anthropic's estate-and-tax-brief skill, part of the Claude for Financial Advisors plugin, a read where some calls were answered and others returned an error comes back with the status `OK`. Its filled fields go into the brief as returned and are never marked pending. A field the read marks "— not available ([system] returned an error: …)" is written in the brief as "— pending [system]", with the error the system returned. The skill gives the reason: an error says nothing about what the system holds. The partner should read that field as still unknown, not as empty.